**Q: "61% cheaper within 2 points" from the Claude API skill's automated search sounds great. What's the fine print?**

Anthropic ran two searches on tau2-bench retail, both on earlier models. The first started from Claude Opus 5 and landed on Claude Sonnet 5 at `low` effort, which is where that figure comes from. Effort and model changes produced the savings; prompt edits brought no durable gain. The margin was narrow: the pass rate stayed inside the band set before the search by only a fraction of a task, and it finished below the stricter floor the search used for its own verdicts. The second search began from the lower-cost model at its default effort and kept no changes at all.